**The `token_endpoint` exchange in MCP authorization**

`token_endpoint` is the authorization server URL where a Model Context Protocol (MCP, version 2026-07-28) client exchanges its authorization code in the OAuth flow for HTTP-based transports. The client sends three things: the code, the PKCE verifier that goes with the earlier `code_challenge`, and the same `resource` value used in the authorization request, which is the MCP server's URL. It receives an access token, and the authorization server can choose to return a refresh token too.